A partnerships lead once walked into a meeting without knowing that the other company had replaced its chief executive days earlier. He wants his weekly preparation to catch that kind of development.

The Common Room plugin's weekly-prep-brief skill includes a recency check for each company, done after the account and contact research. Claude searches `"[company name]" news` for the last 7 days. For executive attendees, it also searches their name for recent posts or interviews.

Two limits apply. The check is secondary to the Common Room data, so it supplements that research and does not replace it. Only noteworthy findings are included, which the skill lists as funding, leadership changes and major press. A new chief executive counts as a leadership change and would go under the brief's This Week's News heading for that meeting.